An aliased provider block is a second `provider "anthropic"` block, with an `alias`, whose `profile` names an organization-level profile:

```hcl
provider "anthropic" {
  alias           = "admin"
  organization_id = var.organization_id
  profile         = "admin"
}
```

A Claude API configuration that creates a team's workspace, service account, federation issuer and federation rule requires it in one case only: when the same configuration also manages Managed Agents resources in a workspace that already exists. Otherwise the Anthropic Terraform provider's default block is enough.